One part of an initiating-coverage report appears first but is drafted last. Anthropic's initiating-coverage skill, in the equity-research plugin of the financial-services repository, instructs Claude to hold off on the Page 1 text until the whole analysis is finished, then synthesize all findings in 500-700 words using 3-4 detailed bullets under bold headers. Task 5, the report assembly stage, calls that opening page the Investment Summary.